**Checking my understanding: with no lot number on the NCR, `root-cause-capa` can't blame a supplier using lot data?**

That's correct. Under the NCR (nonconformance report) contract in the claude-for-manufacturing plugin, found in the GitHub repository anthropics/claude-plugins-official, an absent `lot_number` makes the `root-cause-capa` skill degrade. It isn't blocked, but lot-clustering analysis cannot run, and so a supplier-caused determination cannot be reached on lot evidence. The contract types `lot_number` as a string or null and notes that it drives traceability scope. Its made-up sample NCR fills the field in, alongside the verbatim form:

```yaml
lot_number: LOT-77219
lot_number_verbatim: "77219"
```